**Adding an MCP toolset or another tool during a TypeScript tool run**

An `mcp_toolset` definition introduced mid-run needs its server listed in `mcp_servers`, and the method that adds the definition won't put it there. The same method takes raw definitions and runnable tools (ones that carry their own `run` function), and sends the full definition to the model in both cases. It does not take runnable toolsets, nor a raw definition of a toolset that the runner has already. In the Anthropic TypeScript SDK this method is `BetaToolRunner.addTools()`, which requires `betas: ['inline-tools-2026-09-15']`.